**Q: Logging in to Claude Code with my claude.ai account at work, the browser page says "Couldn't finish loading". IT says `claude.ai` is allowed. Ideas?**

Ask IT about `assets-proxy.anthropic.com`. It serves the scripts for the claude.ai page where you authorize Claude Code in your browser, and a proxy that blocks it can make sign-in fail with exactly that message.

Allowing `claude.ai`, which handles account authentication, covers only part of the flow. Sign-in opens a `claude.com` page in the browser, which redirects to `claude.ai`, so `claude.com` has to be reachable too. The CLI also reaches `claude.com` for pre-approved documentation lookups by the WebFetch tool. OAuth token exchange for claude.ai accounts goes to `platform.claude.com`, so include that host in the same request to IT.